Reviewing a manufacturer's projections, a commercial lender notices that customers appear to take unusually long to pay. She also doubts that the borrowing tab agrees with the main statements.

Two check categories in the 3-statement-model skill cover her concerns. The skill is part of the model-builder plugin in Anthropic's financial-services repository.

The working capital checks tie accounts receivable, inventory and accounts payable to the balance sheet. They also test the reasonableness of days sales outstanding (DSO), days inventory outstanding (DIO) and days payable outstanding (DPO), flagging any that fall outside normal ranges. The slow-paying customers would show up in DSO.

The debt schedule checks tie total debt, meaning current plus long-term debt, to the balance sheet, and they tie the interest calculation to the income statement.